**Q: Negative numbers take a minus sign in models from Anthropic's 3-statement-model skill, right?**

No. The formatting reference of the 3-statement-model skill, in the GitHub repository anthropics/financial-services, puts negative values in parentheses, not minus signs.

The same reference sets several related number and header rules. Currency has no decimals for large figures and 2 decimals for per-share figures. Percentages are shown to 1 decimal place. Headers are bold with a bottom border, and a units row goes below the headers to state what the figures are measured in, such as $ millions or %. The skill belongs to the repository's model-builder agent plugin.